Nadia keeps nudging headings by hand so the gap above each bullet list looks even, and it breaks whenever the text changes. The fsi-strip-profile skill from the investment-banking plugin in Anthropic's anthropics/financial-services repository, which builds strip profiles (dense company profile slides), avoids hardcoded gaps. Its spacing principles put a section's header and bullets in the same textbox and let paragraph spacing do the work: 6 points after the header and 3 between bullets. Inside its `add_section` Python example, where `tf` is the textbox's text frame:

```python
p.space_after = Pt(6)  # Small gap after header

for bullet in bullets:
    p = tf.add_paragraph()
    p.text = bullet
    p.font.size = Pt(bullet_size)
    p.space_after = Pt(3)
```

If content overflows, the spacing principles say to reduce the font by 1pt rather than remove content.